**Q: We're moving to a Claude model newer than the 5.5 generation. Is there a stop reason tied to structured outputs that our switch statement should cover?**

Add a case for `schema_enforcement_failed`. Structured outputs constrain Claude's JSON output, or a strict tool's input, to a JSON schema that you supply. In rare cases a response still might not match that schema, and on models later than Claude 5.5 this value of `stop_reason` can tell you when that happened.

Expect the case to fire rarely, and make your default branch cautious too. JSON output should be parsed only when `stop_reason` is `end_turn`, and a strict tool's input only when it is `tool_use`. With any other stop reason, the output might not match your schema.